December traffic triples for a gift-recommendation agent at a toy retailer, and its Claude API bill follows. The engineering lead lists three ideas: a cheaper model, less reasoning per request, and discounted reuse of the repeated catalog instructions "just until January."

The third idea is prompt caching, and two corrections apply. It goes first, ahead of every other cost lever, and it stays on permanently instead of ending with the season. An agent resends its whole conversation each turn in every month of the year, and caching reprices the already-cached part to the model's cache-read rate without lowering output quality. It was the largest single lever on every model and benchmark Anthropic measured, cutting agent-loop cost several-fold at high hit rates; that figure is directional, not a guarantee.

Model choice and effort exchange quality for savings, so they wait until afterwards.